**How to assemble the scopes for managing a Zoom Phone site**

This procedure draws on the granular OAuth scopes reference in the Zoom plugin, which lives in Anthropic's knowledge-work-plugins repository. A granular scope names one action on one kind of resource. Every scope named below is completed with an `:admin` or `:master` suffix.

1. Note what the app does to the site itself. Creating a phone site needs `phone:write:site`, getting its details needs `phone:read:site`, updating its details needs `phone:update:site`, and deleting it needs `phone:delete:site`. Listing phone sites has its own scope, `phone:read:list_sites`.

2. Add scopes for site settings, which have the resource name `site_setting`. Use `phone:read:site_setting` to get a setting, `phone:write:site_setting` to add one, `phone:update:site_setting` to update one and `phone:delete:site_setting` to delete one.

3. Include the caller ID scopes if the app handles the site's customized outbound caller ID phone numbers. Numbers are added with `phone:write:site_customized_number`, removed with `phone:delete:site_customized_number` and listed with `phone:read:list_site_customized_number`.

4. Append the suffix to each scope.

An app that lists sites, creates a site, adds a setting to it and adds caller ID numbers would end up with the following set in the `:admin` form:

```
phone:read:list_sites:admin
phone:write:site:admin
phone:write:site_setting:admin
phone:write:site_customized_number:admin
```

The same four scopes exist with `:master` in place of `:admin`, for example `phone:write:site_setting:master`.